**Do requests using Claude's memory need a beta header?**

No. You can send the memory tool in a Claude API request without any beta header. The confusion comes from the convenience code around it. The SDK helpers that handle the memory tool interface, and the tool runner that repeats Claude's request-and-result cycle, are found in the SDK's beta namespace. In Python, that means reaching the runner at `client.beta.messages.tool_runner`, and helper classes carry names like `BetaAbstractMemoryTool`. The tool they wrap, `memory_20250818`, has no such requirement.